**Linking our cloud account for Claude user profiles is on today's sprint board as a five-minute task. Any reason to slow down?**

Yes: you can't undo it on your own. Once a cloud account or project is linked to an Anthropic organization, you have no way to unlink it yourself. Two things belong ahead of that task.

The first is picking the organization with care. If you use Amazon Bedrock, Microsoft Foundry or Claude Models on Google Cloud (Google managed) and also serve end customers on the Claude API, the right one is the organization that serves those customers.

The second applies only if you offer end customers zero data retention (ZDR). In that case, plan how to separate traffic with your Anthropic account team before you link anything.